An IT lead at an architecture studio on a Claude Team plan is about to roll out a drawing-checklist workflow to all staff. Months ago, a colleague switched off Claude's ability to run code, and nobody remembers to mention it.

That earlier change would block the rollout. Skills, the packaged workflows that an owner can provision for a Claude organization, require code execution to function. When code execution is disabled, skills are not available.

The check comes before any provisioning. The owner opens Organization settings > Plugins & skills, selects the "Policy" tab, and confirms that two toggles are on: "Cloud code execution and file creation" and "Skills". Both are needed, so having "Skills" on while code execution stays off is not enough. This prerequisite applies on Team and Enterprise plans, where organization-wide skill management is offered.